Suppose you have a named subagent in Claude Code and want sessions to begin as that subagent, running with the prompt, tools and model defined for it. A settings key handles this: `agent`. Because its scope covers all four settings locations, it works at the user level, the project level, the local level, or in organization-managed settings.